An engineer on a podcast summarizing service runs a script to link a Claude workspace to the company's Google Cloud Storage bucket. It fails, logs only "request failed", and leaves her unsure whether the workspace is half changed. Her instinct is to register a fresh bucket.

The Admin API for Enterprise Frontier Safeguards (EFS, beta) puts the reason for a failed attach of a customer-owned bucket in `error.details.error_code`, so the script should log that field and the `message`. A failure with `storage_verification_failed`, `human_review_on_with_external_storage`, `approval_required`, `baa_confirmation_required`, `workspace_policy_violation`, `storage_not_attachable`, or `storage_profile_mismatch` changes nothing unless the `message` lists changes that were saved.

For `storage_verification_failed`, she does what `error.details.failed_checks` says. She contacts the Anthropic account team before registering another bucket.